**`include_default` and `ids` when listing workspaces in PHP**

`include_default` is a parameter of the list workspaces call in the Anthropic PHP SDK, added in version 0.55.0 on 2026-10-06. `ids` is a filter on the same call, added in version 1.5.0 on 2026-11-04. Another filter for listing workspaces, `user_profile_ids`, arrived in version 1.18.0 (2026-12-07).